**How `path_prefix` matches paths**

In List Memories, the beta Claude API endpoint that lists the text documents in a memory store, the `path_prefix` query parameter follows two rules. Its value has to end with `/`, and it is compared against whole path segments rather than partial names. With `path_prefix=/notes/`, the memory at `/notes/todo.md` is returned, while the one at `/notes-archive/todo.md` is not. The value appears in request URLs, so keep secrets and personally identifiable information out of it.